**The `mcp-proxy` log with several installs**

The log of `mcp-proxy`, the tunnel stack's proxy, has to be read on each cluster or host when a Claude Enterprise MCP tunnel runs on more than one. Repeat the test tool call until every one of them shows a new line. The exception is a procedure that names the install to test. When you add another install to an existing tunnel, keep testing until the log of that install shows `request completed` with status `200` or `202`.